**Incident review: the inventory summary that arrived twice**

*System:* a scheduled deployment in Claude Managed Agents (beta header `managed-agents-2026-04-01`). A scheduled deployment starts an agent session on its own each time a cron schedule fires.

*What happened.* A warehouse team's summary agent ran with this schedule:

```json
{"type": "cron", "expression": "30 1 * * *", "timezone": "America/New_York"}
```

The expression is standard POSIX cron, read as `minute hour day-of-month month day-of-week`, so it means 1:30 AM every day. The timezone is an IANA identifier. On the night the clocks fell back, the team received two summaries.

*Cause.* Schedules match literal wall-clock time. That is convenient for most of the day: `"0 20 * * *"` in `America/New_York` fires at 8:00 PM local under both EST and EDT. Around a daylight saving change it has two side effects. A local time that occurs twice on a fall-back day fires twice, and a local time that does not exist on a spring-forward day, such as 2 AM, is skipped.

*Evidence.* Each trigger attempt, successful or not, writes a deployment run record with a `drun_` ID. The team found two successful records for that night, each with its own `session_id`. A failed record would have carried an `error` whose `type` explains why session creation was rejected.

*A false lead.* Both runs started a few minutes after 1:30, which at first looked like a fault. It is normal. `schedule.upcoming_runs_at` lists the exact configured times, while execution is jittered to distribute load by up to 15% of the interval between runs, with a 5-second floor and a 9-minute cap.

*Fix.* The job cannot tolerate duplicates or gaps, so it had to leave the 1-3 AM local window or switch to UTC. The team moved it to `"30 4 * * *"` and stopped treating the listed timestamp as a delivery deadline.